Access to a Claude Code network activity export for a particular hour leaves a record in the Compliance API activity feed. An export request that did not complete successfully is marked with `failed` set to true. The hour covered by the export is given in UTC as a date-time string in `hour`, though that field is optional and may be missing or null. In results from GET `/v1/compliance/activities`, these records have the type `ccr_agent_proxy_network_events_listed`.